Claude can help with conflicting sources in a literature review. When two papers disagree, Claude investigates why they contradict each other and searches for additional papers that might explain or resolve the discrepancy. In Claude Academy's workflow, where PubMed is connected for searching, the example follow-up prompt is: "Paper A claims [finding] while Paper B claims the opposite. Analyze why they contradict and search for other papers that might resolve or explain this contradiction."